A proxy for the `anthropic` Python SDK 1.x can be described in two ways: as a plain URL string such as `"http://proxy.example"`, or with the `httpx2.Proxy` class from `httpx2`, the API-compatible fork of `httpx`. Either one replaces the proxy type names that the SDK re-exported in 0.x. Those names, `anthropic.ProxiesTypes` and `anthropic._types.ProxiesDict`, were removed in 1.x, so any reference to them has to be rewritten during the upgrade.